A submission to a Model Context Protocol (MCP) repository may be closed when its author shows no clear grasp of the proposed changes, even if AI use was declared. It may also be closed when it seems to ignore the rule that AI assistance and its extent be disclosed, and the appearance of non-compliance is enough. The project's right to close submissions in both situations is written into the MCP AI Contribution Policy.